`DocumentBlockParam` is the content block for PDF and document input in the Claude API C# SDK. Its `Source` property takes the `DocumentBlockParamSource` union, which has five variants: `Base64PdfSource`, `UrlPdfSource`, `PlainTextSource`, `ContentBlockSource` and `FileDocumentSource`. The code below picks the first of them for a base64-encoded PDF.

```csharp
new DocumentBlockParam { Source = new Base64PdfSource { Data = base64String } }
```